Billing, a page in the Claude Console, is where a Claude API customer manages payment methods. Its address is `platform.claude.com/spending/billing`. The same page sells API credits, with a minimum purchase of $5 USD. Major credit cards are accepted for standard accounts, while invoicing and other methods are something enterprise customers arrange.